The prior-appearance rule of `web_fetch` in Claude Managed Agents (beta) lets the tool open only URLs already present in the session. Its effect is to reduce the chance that injected text builds a URL carrying private data. It does not remove the risk, because end-user text, search results, fetched pages and custom tool results can all still add URLs. Keep `allowed_domains` set on the tool for that reason. A similar rule exists in the Messages API, with a different list of sources.